`mode` and `message` are the two parameters that every Model Context Protocol (MCP) `elicitation/create` request MUST include under the 2026-07-28 specification. `mode` is a string, either `form` or `url`, and `message` is a human-readable string explaining why the interaction is needed. One exception exists for backwards compatibility: form mode requests MAY omit `mode`, and clients MUST treat a request without that field as form mode.

```json
"params": {
  "mode": "form",
  "message": "Please provide your GitHub username",
  "requestedSchema": {
    "type": "object",
    "properties": { "name": { "type": "string" } }
  }
}
```